**Q: When WebMCP Evaluator suggests new tools, are they connected to real things on my page? A colleague told me each suggestion points to something specific.**

Your colleague is right. In the build plan that WebMCP Evaluator produces for a public HTTPS page, the "Recommended tools" part lists tools to add, and each one is tied to a link, a form, or a registered tool on that page. A registered tool here means a WebMCP tool that the page already registers. Those ties match the claim in the plugin's Claude marketplace listing that the plan rests on the page's own content rather than on generalized advice about readiness for AI agents.